**Memory version: a definition**

In Claude Managed Agents, a memory version is the immutable record that a memory store writes each time one of its memories is mutated. Memory stores, which are in beta, let an agent carry information from one session to the next. Version IDs take the form `memver_...`. The store owns these records, and the memory they describe does not, so deleting a memory leaves its versions in place. Together the versions form the store's audit trail, which covers deleted memories as well as live ones for as long as the versions are retained.